**Just checking that I have the Diffit flow right: I tell Claude what I want, Diffit builds it, and then I do the editing and printing over in Diffit?**

Yes, that matches the workflow in Diffit's Claude marketplace listing. The first step is a request to Claude. In the listing's words, "Just ask Claude for what you need, and Diffit generates it while you watch." Claude takes the request, and Diffit is the one that generates the resource. Afterward you can open the resource in Diffit, where the listing names the follow-up options: you can edit it, add activities to it, and either print it or export it to your favorite tool.